Halfway through hand-writing Terraform for a bucket, a key and some roles, a developer at a moving-company estimator stops to wonder whether Anthropic supplies this already. The Google Cloud Storage bucket was registered earlier through the Admin API for customer-owned storage, part of Enterprise Frontier Safeguards (beta) on Claude Platform.

Anthropic does supply it, and the file comes from the Claude Console:

1. Open the Data retention page and select **Organization** at the top, checking that the current Anthropic organization is the one that registered the bucket.
2. Click **Finish setup** next to the registered bucket.
3. Select **Terraform** and enter the Google Cloud project's ID.
4. Download `customer-bucket-setup-gcs.tf` into an empty folder.

The same dialog displays the two `terraform` commands, already filled in with the company's own values, to run in that folder.